`settings.model` is a read-only string in the `anthropic_beta_claude_tag_slack_workspace` data source of the Anthropic Terraform provider. It states the model Claude uses, in one of two forms: a model identifier or the name of a model line. The nearest settings level that sets it decides, and when no level sets it, Claude uses the product's default model.

```hcl
output "model" {
  value = data.anthropic_beta_claude_tag_slack_workspace.main.settings.model
}
```